Two trivia questions out of a large bulk run were declined, and the pub-quiz company's print order goes out this evening. Its developer's only retry routine queues another bulk job and waits for it to finish.

Claude Platform allows two routes for requests refused in a Message Batch, the feature that runs many Messages API requests asynchronously. One is a second batch addressed to another model. The other is to send the refused items to that model as normal Messages API requests, which skips the wait for a batch and suits a small number of refusals like these two.

The preparation is the same on both routes. Refusals appear as `succeeded` results with the stop reason `refusal`, and the original prompt is found by `custom_id` in the company's own data. The request's settings have to fit the second model, and a refusal for reasoning extraction needs a new prompt instead.